Mei teaches high school chemistry and can describe precisely how she wants lab handouts prepared, but she would like help turning that description into something Claude can reuse. Later she will want a second opinion on the result.

One tool covers both needs: the skill-creator skill. Anthropic's Complete Guide to Building Skills for Claude says that it is built into Claude.ai and available for Claude Code. It can generate skills from descriptions, and it can review skills and provide recommendations.

To build, the guide suggests this request:

```
Help me build a skill using skill-creator
```

For validation, skill-creator can assess an existing skill when asked:

```
Review this skill and suggest improvements
```

Mei works in Claude.ai, where skill-creator is built in. She sends the first request with her description of the handouts, and uses the second once a draft exists.